**What's the minimum I have to put in a Claude API `search_result` block?**

Four fields are required in this block, which supplies your own content for Claude to cite. The `type` field must be the string `"search_result"`. The `source` field is a string saying where the content comes from, and `title` is a descriptive title string. Finally, `content` is an array of text blocks that hold the actual material.

```json
{
  "type": "search_result",
  "source": "https://example.com/article",
  "title": "Article Title",
  "content": [{"type": "text", "text": "..."}],
  "citations": {"enabled": true}
}
```

The `citations` field shown here is optional, but citations are off by default, so include it when you want them.